Anthropic's side of SPIFFE federation can be configured through API calls or by hand, and the values are identical in both cases. Either way, a SPIFFE workload that calls the Claude API ends up with a federation issuer, a service account and a federation rule. API-based setup sends the values to the Admin API. Manual setup uses a Claude Console wizard that creates all three resources: open `platform.claude.com/keys/workload-identity` (the Workload identity page), click **Connect workload**, then pick **Custom OIDC**.